`service.name` and `service.version` are resource attributes attached to every OpenTelemetry event that Cowork exports. The first always has the value `cowork`. The second holds the version of the Claude app. Together they label each event with the service that produced it and the app version involved. Cowork's OpenTelemetry monitoring is available on Team and Enterprise plans, and events are exported only after an admin configures an OTLP endpoint.